The `ttl` key inside a `cacheControl` array sets the time to live of a prompt cache entry in the Anthropic PHP SDK. The value `'1h'` requests a 1-hour TTL, and it appears alongside `'type' => 'ephemeral'` on the block being marked for caching. A system text block with this setting looks like this:

```php
system: [
    ['type' => 'text', 'text' => $longSystemPrompt, 'cacheControl' => ['type' => 'ephemeral', 'ttl' => '1h']],
],
```